During a code review, a junior C++ developer asks his mentor a question: once the server has answered a request, what has to happen before his handler function actually runs?

For the Zoom Windows SDK, the partner-built Zoom plugin in Anthropic's knowledge-work-plugins repository answers this in its Windows message loop guide. The guide says the SDK uses COM/Windows messaging for asynchronous operations, in four steps. First, an SDK thread receives the response from Zoom servers. Second, it posts a Windows message to the application's message queue. Third, the application must process that message via `GetMessage()` or `PeekMessage()`. Fourth, the message is dispatched, and only then is the callback function invoked.

The third step belongs to the application. If his code skips it, messages pile up in the queue and the fourth step never happens, even though the response has already arrived.